**Confirming that the search index hides a file from Claude**

To learn why Claude's Microsoft 365 connector misses a file that SharePoint finds, compare an unfiltered search, with `queryString` `"(budget)"`, against this filtered one. Swap `budget` for a rare word from the file.

```
POST https://graph.microsoft.com/v1.0/search/query
{"requests":[{"entityTypes":["driveItem"],"query":{"queryString":"(budget) AND isDocument=true"},"size":100,"sortProperties":[{"name":"LastModifiedTime","isDescending":true}]}]}
```

If only the unfiltered search returns the Word, Excel, PowerPoint or PDF file, the index isn't marking it as a document, and Microsoft Support should receive both searches in a case. If neither returns it, the cause lies elsewhere. Both run in Graph Explorer, signed in as someone who can open the file, with Files.Read.All consent if prompted.